**So my app sends a long chat history plus some big photos, and today the Claude API came back with 413. Should I just wait a bit and retry?**

Waiting won't solve it, because 413 Request Too Large (`request_too_large`) is not retryable. The Claude API returns it when the request body is over the maximum size or when image data is too large, and your request could be hitting either cause.

Shrink the input before sending it again. You can truncate the conversation history, compress or resize the images, or split large documents into chunks. With long chats and large photos, the first two options apply directly.